Budget season has arrived at a regional veterinary chain, and the finance lead wants a cost estimate for the appointment-notes summarizer before approving it. The tool sends requests to Claude through Amazon Bedrock's `bedrock-runtime` endpoint, the one that offers the `InvokeModel` and `Converse` APIs. Until now, the developer has been copying numbers from an old forum thread into a spreadsheet and is not sure they are right.

AWS publishes pricing information for Bedrock in two places, and both apply to this setup:

- The Amazon Bedrock pricing page, at https://aws.amazon.com/bedrock/pricing/
- The Bedrock pricing guide, which is part of the AWS documentation, at https://docs.aws.amazon.com/bedrock/latest/userguide/bedrock-pricing.html

The developer can open both, replace the forum figures with what AWS lists, and put the two addresses in the spreadsheet so the finance lead can check the estimate.